# Issue: connector text verifier reports false failures

**Component:** the job that checks connector text in Compliance API remote session transcripts (Claude Enterprise).

**Background.** In some organizations, Claude sends long text to a connector through a file. The `tool_use` block's `input` then holds `sha256:<hash>:<path>` instead of the argument, and the `tool_result` ends with one entry per reference: the line `[Text from file sha256:<hash>:<path>]`, then the text. Because a tool can return look-alike text, the job confirms each entry by comparing the SHA-256 hash of the UTF-8 text after the first line with the hash in `input`.

**Symptom 1: long entries never match.** The job used default parameters, which cut each entry to 10,000 bytes. The check is valid only on an untruncated entry. Fix: send `tool_result_max_bytes=-1` and skip anything still truncated. A first patch sent `tool_result_max_chars`, which is the parameter for chat messages, where the default is 10,000 characters.

**Symptom 2: "reference without entry" errors.** A missing entry is a possible outcome. It happens, for example, when the call was denied, the user stopped Claude while it was running, the text was edited before it was sent, or the session ran on a self-hosted runner pool. File uploads and attachments carry the same kind of reference and get no entry. Fix: label these "no entry."

**Symptom 3: crashes on headers with no hash.** The header `[Text from file <path>]` belongs to a connector result saved to a file. That `tool_result` holds the file's path and a short preview, then one or more entries of saved text, which can be absent when, for example, the result was too long to show in the conversation. Saved text has no hash to check. Fix: label it "not verifiable."